`OrganizationUser` is the object that the Claude API's Get User endpoint returns. Get User, called as `GET /v1/organizations/users/{user_id}`, retrieves a member of the organization by user ID, and the `OrganizationUser` object in the response represents that member. Code that calls this endpoint should expect one such object for the ID it supplied in the path.